An event later than a model's training cutoff makes a test item that the model is expected to miss. In one recorded eval run, the model replied that the 2024 Super Bowl had not yet been played, although the reference answer states that the Kansas City Chiefs beat the San Francisco 49ers. That item is the third question of the human-graded eval in "Building evals", the Claude Cookbook recipe published March 3, 2024. Its Python code selects `claude-opus-4-8`, though the saved reply does not identify the model that wrote it.